At a payments startup, a release-notes skill pulls in recent commit messages by embedding a shell command in its body text. The author sees no hooks or servers in the plugin and is surprised that it is rated above the `contained` level.

The rating is the `reach` field of the Plugins API for Claude Enterprise, which summarizes how far a version reaches on members' machines and beyond. A version meets a `privileged` condition when one of its skills or commands contains the syntax for a shell command below its frontmatter. Claude Code can run such a command before it sends the text to Claude.

Leaving the command incomplete in the file does not avoid the condition: text that an argument or a plugin option can turn into such a command counts too. The author should check both the literal text and the places where values get filled in.